**Making the context-writing model easy to swap**

New Claude models are released over time, so code that writes contextual descriptions for document chunks is simpler to update when the model name is declared at the start. The Claude Cookbook's contextual retrieval guide, published September 13, 2024, follows this practice in Python. Descriptions are produced through a client from the `anthropic` library, `anthropic.Anthropic()`, and the chosen model, `claude-haiku-4-5`, is stored in a variable called `MODEL_NAME`.

```python
import anthropic

MODEL_NAME = "claude-haiku-4-5"
client = anthropic.Anthropic()
```